**If the SDK managed to parse a streamed tool input without throwing, can I trust that the fields are all there?**

A successful parse doesn't guarantee that. With eager input streaming (`eager_input_streaming: true`, which streams tool input as it is generated), the Claude TypeScript SDK parses each tool input when its block closes, and that parser is tolerant. Input with a missing field or a field of the wrong type can get through it. In the beta tool runner, `betaZodTool` supplies the second check: it validates the parsed input against your Zod schema and does not call `run` when validation fails. A `betaTool()` JSON-Schema tool has no such runtime check, so validate inside `run`. JSON that cannot be parsed at all is a different case: it rejects the runner's `for await` loop.